Handwritten HTTP code connects a real-estate listing site to the Claude API: strings glued into JSON on the way out, a fragile parser on the way back. The Java developer who inherited it wants a maintained library instead.

That library is the Anthropic Java SDK. Its coordinates are the group ID `com.anthropic` and the artifact ID `anthropic-java`. For version 3.27.0, a Gradle build needs one line:

```kotlin
implementation("com.anthropic:anthropic-java:3.27.0")
```

A Maven project declares the same three values in XML:

```xml
<dependency>
    <groupId>com.anthropic</groupId>
    <artifactId>anthropic-java</artifactId>
    <version>3.27.0</version>
</dependency>
```

The project must run on Java 8 or later. With the dependency in place, the listing site can describe requests through the SDK's builder classes and remove its own JSON assembly. Cloud platform integrations and the client-side MCP helpers are not included in this artifact and come as separate add-ons.